The security reviewer at a university's IT department dislikes broad wildcard rules and sends back a firewall request for Claude Desktop because it contains entries such as `*.anthropic.com` and `*.claude.ai`. The administrator can resubmit with a narrower allowlist that replaces the broad one and names most Anthropic hosts individually:

```text
anthropic.com
api.anthropic.com
s-cdn.anthropic.com
assets-proxy.anthropic.com
claude.ai
a.claude.ai
assets.claude.ai
downloads.claude.ai
*.livepreview.claude.ai
claude.com
platform.claude.com
sso.claude.com
*.livepreview.claude.app
*.claudeusercontent.com
*.claudemcpcontent.com
```

Four wildcards are left: `*.livepreview.claude.ai`, `*.livepreview.claude.app`, `*.claudeusercontent.com`, and `*.claudemcpcontent.com`. They can't be turned into fixed names, because certain subdomains are generated dynamically. This narrower list still has to be paired with the third-party browser-check hosts `hcaptcha.com`, `*.hcaptcha.com`, and `challenges.cloudflare.com`.